**The usage-limit pause in dynamic workflows**

The usage-limit pause is how an eligible Claude Code dynamic workflow run, a script orchestrating many subagents, responds when an agent hits your claude.ai usage limit. The run pauses instead of failing that agent: affected agents wait for the reset and no new agents start. Shortly after the limit resets, the waiting agents run again and the run continues on its own. It requires Claude Code v2.1.271 or later, or v2.1.319 or later in the Desktop Code tab. On earlier versions, the affected agents fail.